**What exactly is Claude Corps? I keep seeing the name and assumed it was a software plan for charities.**

Claude Corps is a fellowship program funded and managed by Anthropic, and its core offering is people. It places early-career fellows who have been trained in AI inside mission-driven nonprofit organizations, where they work full-time and in person on real projects. Each fellowship lasts 12 months and is fully funded. The nonprofit that takes on a fellow is called a host organization. Software is part of the package, since hosts also receive Claude licenses and API credits, but the defining feature of Claude Corps is the embedded fellow who spends the year working within the organization.